A call that completes with no error may still hold a refusal, even after retries on other Claude models. Take a request to `claude-opus-5-5` with `claude-opus-4-8` as the only backup: if both decline, the caller receives the final refusal, the one from the end of the list, as an ordinary response. Nothing is raised. That is how client-side fallback, the beta refusal-retry middleware in the Claude SDKs, finishes when its list runs out.